An account manager sees that a customer's email gives one value for a requirement while a formal-looking attachment gives another. His instinct is to use the attachment's value and move on, since it seems more authoritative.

The `customer-inquiry-intake` skill in Anthropic's Claude for Manufacturing plugin tells Claude not to make that choice. Its rule is "Never silently pick one," and it names the tempting shortcuts: not the later value, not the stricter one, and not the one in the more official-looking document. Both values go into the ambiguous register, the list of fields where two sources disagree, each with its source and with why the difference matters. The estimator picks. Downstream, the plugin's `quote-build` skill quotes against one value while naming the other explicitly, so the conflict stays visible.